**How do I see which encryption keys and storage buckets a user profile has for Claude on Google Cloud?**

Call the Get Google-Managed Data Controls endpoint, which is part of the beta user profiles area of the Claude API. It is a GET request, and the profile's ID goes in the path in place of `{user_profile_id}`:

```
GET /v1/user_profiles/{user_profile_id}/providers/google/data_controls
```

The response gives the profile's encryption keys and storage buckets for Claude on Google Cloud's Agent Platform. It also includes the status of each region, so a single call shows you both the keys and buckets and where each region stands.